**Q: I assumed `client.beta.messages` in the Anthropic TypeScript SDK talks to a separate beta URL, something with "beta" as a path segment. I need to allow the paths in our proxy. What are they?**

The paths are the ones that the non-beta `client.messages` methods use. `client.beta.messages.create({ ...params })` calls POST /v1/messages, and `client.beta.messages.countTokens({ ...params })` calls POST /v1/messages/count_tokens.

The difference you will see in TypeScript is in the return types, which gain a `Beta` prefix:

```ts
client.beta.messages.create({ ...params })      // BetaMessage
client.beta.messages.countTokens({ ...params }) // BetaMessageTokensCount
```

By comparison, `client.messages.create` returns a `Message` and `client.messages.countTokens` returns a `MessageTokensCount`. When you move a call into the beta namespace, update its type annotations to `BetaMessage` or `BetaMessageTokensCount`.